**Merchant agent in Claude for commerce: which systems, which skills?**

Five of each. The merchant agent is the half of the open-source Claude for commerce blueprint that supports the people running the store. It reaches your analytics, catalog, inventory, pricing, and campaign systems, and it does so through its own backend interface, separate from the one that the customer-facing shopping agent uses. Its five skills cover:

- performance insights
- inventory and operations
- catalog and listings
- pricing and promotions
- marketing campaigns

When you adapt the blueprint by hand for store staff or platform sellers, the merchant backend interface is the part that you implement over those services.